**Why a Claude Code review may leave out commits you already pushed**

Commits missing from a Claude Code bug review with no target often trace to the comparison point. On Claude Opus 5 with `medium` or `high` effort, and no detected Graphite or git-town stack, the baseline is your branch's upstream, so work already pushed there is skipped. For other models or effort levels, Claude Code v2.1.359 or later can use a fork's remote named `upstream` as the baseline, which excludes commits that remote already has. Both rules govern `/code-review` typed without a target.